**Are there organizations that can't use organization webhook endpoints at all?**

*I'm sketching an integration on the Claude API and want to know about hard exclusions before I build around org-level webhooks.*

Yes: organizations with HIPAA readiness enabled can't use them. Organization webhook endpoints, which belong to the organization instead of one of its workspaces, are in beta and are not available to those organizations. That rules out calls like `GET /v1/organizations/webhooks/{webhook_endpoint_id}` for them.

For other organizations, access still has conditions. Anthropic turns the feature on for each organization, and every request must send `anthropic-beta: webhooks-2026-10-07`. If either condition isn't met, the Claude API returns `404`.